**Adding a marketplace from GitLab, a hosted file, or a checkout**

A plugin marketplace (a catalog for Claude Code plugins) in a repository on any git host can be added by its full clone URL. For a hosted `marketplace.json`, pass the file's `https://` URL, and for a local checkout, pass `./path` or an absolute path. The two-part `owner/repo` form applies only to GitHub and obeys GitHub's naming rules. Writing `gitlab.example.com/group/project` or `github.com/owner/repo`, with a hostname or extra segment, makes Claude Code refuse with `'<source>' is not a valid GitHub owner/repo shorthand`.